Before a connector's live interface is rendered in a Claude conversation, the host is able to review its HTML content, and the server behind it has to have declared in advance the external domains it needs. Once displayed, the view sits in a sandboxed iframe under strict Content Security Policies, and every exchange between it and Claude travels as auditable JSON-RPC messages. These measures protect the in-chat views of interactive connectors.